**Migration day is coming for our Amazon Bedrock ZDR setup. Does anything need to be on the Claude requests themselves, or do we only repoint them?**

Each request needs an identifier as well. When you move eligible end customers' traffic to the AWS account that has zero data retention (ZDR), every request carries the user profile ID of the end customer it's for, placed in the request body. If you serve two eligible businesses from that account, each business's requests use its own ID. Start the move only after your Anthropic account team confirms that ZDR is on. Since ZDR on Amazon Bedrock applies to a whole AWS account, end customers who aren't eligible, along with your company's own usage, belong in another account.